**Q: We installed the Claude Enterprise MCP tunnel Helm chart under our own install name instead of `mcp-tunnel`. How do I pull the tunnel client's connection lines from every pod to verify the forward proxy setup?**

Start from the standard command and put your install name where `mcp-tunnel` appears:

```bash
kubectl -n mcp-tunnel logs -l app.kubernetes.io/component=gateway -c tunnel-client --prefix --tail=-1 |
  grep -E "relay authenticated|at capacity"
```

The `-l app.kubernetes.io/component=gateway` selector picks the pods with that label, and `-c tunnel-client` reads their tunnel client container. Leave those as written.

In the output, `relay authenticated` shows that Anthropic accepted the connect token. Those lines must list your route names, and no `at capacity` line should appear.